**Questions and Answers: How Adspirer Search Ads Handles Budget**

*What is Adspirer Search Ads?*
It is a plugin on the Claude marketplace that works as a paid search agent across Google Ads and Microsoft Advertising (Bing Ads).

*How does it direct spending?*
Its listing names three activities. Adspirer manages bids and bid strategies, it paces spend so that budgets land where the user wants them, and it shifts money toward whatever is converting.

*What does it do with keywords?*
Keyword research and match types are part of its job, according to the listing. A match type sets how closely a search has to fit a keyword. The listing adds that Adspirer harvests high-intent search terms and prunes negative keywords that drain budget.

*Which audits and metrics are included?*
Adspirer includes wasted-spend audits and Quality Score diagnostics. It reports on three metrics: ROAS, or return on ad spend; CPA, or cost per acquisition; and CPC, or cost per click.

*How many tools does the plugin have, and which concern setup?*
The total is 15. Five of them are setup and status tools, namely `start_here`, `activate_ad_accounts`, `get_connections_status`, `get_tool_schema` and `get_usage_status`.